Fatima, tenant administrator at a port authority, has been told that the operations organization should stop using one level of Claude access. Twenty-five people there use it today, and she does not want anyone left without a place.

In Claude for government, she prepares before setting the seat tier to 0. First, on the **Seats** page in the tenant admin portal, she gives operations enough seats on another tier. Next she asks the organization's owners to move three things to that other tier: their group mappings, the **New members start here** mark, and anyone still on the old tier. Only then does she set the old tier to 0 under the organization's name and click its **Save**. Skipping the move of people fails, because a save that reduces a tier below the number seated on it is rejected.